`ThinkingBlock`, in the namespace `Anthropic\Messages`, is the Anthropic PHP SDK class for a content block that holds Claude's extended thinking, available in its `thinking` property. When a response includes thinking, one or more of these blocks precede the `TextBlock` in `$message->content`. A loop that checks each block reads both kinds:

```php
use Anthropic\Messages\ThinkingBlock;

foreach ($message->content as $block) {
    if ($block instanceof ThinkingBlock) {
        echo $block->thinking;
    } elseif ($block->type === 'text') {
        echo $block->text;
    }
}
```